A sales operations analyst, Priya, is rolling Claude out to reps who each cover different accounts. She wonders whether every rep will have to state their patch at the start of each question.

With the partner-built Common Room plugin in the anthropics/knowledge-work-plugins repository, they don't. All skills that scope to a user's territory automatically fetch the `Me` object from Common Room. This object provides three things: the user's profile, their role, and "My Segments". The skills use it so that queries default to the territory of the person asking. Account research is one example, since it scopes to "My Segments" automatically.

The behavior applies to the skills that scope to territory, and the fetch happens without the rep requesting it. For the details, Priya can read `references/me-context.md` in the plugin.